During setup, the deputy general counsel of a software company turns up five AI tools nobody approved. Her company also both sells its own AI and uses other firms' AI, and she is unsure where to start.

The ai-governance-legal plugin's cold-start-interview skill, in Anthropic's claude-for-legal repository, handles both points. Any shadow AI it surfaces, meaning AI used beyond the approved tools, goes into the use case registry with this marker:

```
[UNDOCUMENTED — NEEDS TRIAGE]
```

The plugin's triage skill picks those entries up. The stated reason is that a registry calibrated only to formal deployments while unapproved tools run is "a registry that lies." For a company that is both builder and deployer, the skill establishes which side is the larger governance surface area for now and goes deep there first.